A specialist, at times reading on a phone, should be able to get through one section of a trial forecast in ten minutes and trust every number in it. The report is kept short and easy to skim, and its formatting is consistent: level 2 for report parts, level 3 for each trial or stage subsection, and bold run-in text for labels within a block. Every bullet is a full sentence on a line of its own, since an inline run such as " - a - b" does not render as a list. Anthropic's clinical-trial-forecast skill specifies this in its report style guide.